### Stripping thinking without losing tool calls

*Need Python that removes thinking from a saved assistant turn but leaves its tool blocks alone. It goes after a `compaction` block.*

Copy the message with a filtered `content` list, then discard anything left empty. This assumes you stored each reply as `{"role": "assistant", "content": response.content}` with the Anthropic Python SDK:

```python
preserved_messages = [
    {
        **message,
        "content": [
            block
            for block in message["content"]
            if block.type not in ("thinking", "redacted_thinking")
        ],
    }
    if message["role"] == "assistant"
    else message
    for message in messages[-3:]
]
preserved_messages = [
    message for message in preserved_messages if message["content"]
]
```

Text and tool blocks pass through as they were, and user messages aren't touched. The second filter drops an assistant turn that held only thinking. The cleanup matters for threshold compaction (beta) on models with preserved thinking, where old thinking blocks can cause a 400 error after a summary.